How large may a fixed thinking budget be on a Claude API request? The answer starts with whether Claude is thinking between tool calls. If interleaving isn't in effect, the number has to stay under `max_tokens`. If the request uses the interleaved thinking beta, `interleaved-thinking-2025-05-14`, the limit is instead the model's context window size, and a budget equal to that size is still acceptable. The beta works only on certain models, and Claude Opus 4.6 isn't one of them. The number being checked is `thinking.budget_tokens`, part of the deprecated extended thinking setting, and oversized values get a 400 `invalid_request_error`.